**Why `.orElse(false)`? A code review has this line in our Claude Managed Agents download loop and I'd like to know if it can go.**

```java
if (!entry.downloadable().orElse(false)) continue;
```

Keep it. The line does two jobs. First, it filters: the file list you get from `client.beta().files().list(...)` with `.scopeId(session.id())` holds the files you mounted into the session as well as the session's output files, so the loop should check each entry before downloading. Second, it handles absence: in the Anthropic Java SDK, `entry.downloadable()` is optional, and `.orElse(false)` treats a missing value as not downloadable. An entry reaches the download code only when the value is present and true; false and missing both lead to `continue`.